# Troubleshooting: "This site is blocked by your organization's policy" in the Cowork built-in browser

**Symptom**

A user on a Team or Enterprise plan types an address into the browser built into the Claude Desktop app, which Claude Cowork uses without needing the Claude in Chrome extension. The page opens, but a banner reads "This site is blocked by your organization's policy", and Claude cannot act on the page.

**Cause**

The URL is blocked by the organization's site access settings, and this is the intended behavior. Those settings determine which URLs Claude can navigate to and act on. They do not stop a page from loading when a person enters a blocked address manually. In that case the page appears with the banner, and Claude's tools are disabled on it.

**Why a Claude in Chrome rule affects this browser**

Owners sometimes look for a separate list for the built-in browser. None exists. The allowlist and blocklist that apply to the Claude in Chrome extension also apply to the Cowork built-in browser.

**What an owner should check**

- **Blocklist:** this holds the sites Claude should never access, regardless of other settings. It adds a layer of protection on top of Claude's default blocked categories. Because it holds regardless of other settings, allowlisting the same site does not lift the block.
- **Allowlist:** this holds the sites Claude is permitted to access. If Claude is meant to work on the site, confirm that it appears here.

Any edit changes Claude's access in both the extension and the built-in browser, so consider both uses before changing an entry.